**Three Listing-Level Skills Compared: compare-prices, find-tag-gaps and study-one-listing**

The Competitor Shop Tracker for Etsy plugin in the Claude marketplace includes six skills, which are named tasks intended for particular seller requests. They are compare-etsy-shops, compare-prices, find-tag-gaps, follow-competitor-shops, study-one-listing and top-shops-in-category. Three of the six, compared below, center on Etsy listings.

| Skill | What it examines | What it does | Meant for when a seller |
|---|---|---|---|
| compare-prices | Top Etsy listings for the same kind of product | Compares their prices with the seller's price | asks what others charge, or whether their price is too high or too low |
| find-tag-gaps | Top Etsy listings and the seller's own listing | Finds tags the top listings share and the seller's listing does not use | asks what tags competitors use or which tags are missing, or wants to compare tags with top listings |
| study-one-listing | One public Etsy listing | Looks closely at title, tags, price, details and options, and says what can be learned without copying | sends a competitor's listing link |

The first two skills are alike in shape. Each one holds something of the seller's own against a group of top listings, and each concentrates on a single attribute: price for compare-prices, tags for find-tag-gaps. The third reverses those proportions, since study-one-listing covers only one listing but goes through five aspects of it. Tags and price are among those five, so a competitor's tags or price can come up in study-one-listing as part of a close look at that one public listing.